**Q: I thought the proxy certificate in the Claude MCP tunnels quickstart lasted ten years like the CA. Am I misremembering?**

Yes. The CA gets 3650 days, but the proxy's server certificate (`data/tls.crt`, key `data/tls.key`) is signed for 90. In the quickstart for MCP tunnels on Claude Platform (research preview), it is RSA 2048, its CN is your tunnel domain, and its SANs cover that domain plus the wildcard. On macOS or Linux, with `TUNNEL_DOMAIN` exported and your CA in `data/`:

```bash
cat > data/tls.ext <<EOF
subjectAltName = DNS:${TUNNEL_DOMAIN},DNS:*.${TUNNEL_DOMAIN}
authorityKeyIdentifier = keyid,issuer
extendedKeyUsage = serverAuth
EOF

openssl req -newkey rsa:2048 -nodes \
  -keyout data/tls.key -out /tmp/server.csr \
  -subj "/CN=${TUNNEL_DOMAIN}"
openssl x509 -req -in /tmp/server.csr \
  -CA data/ca.crt -CAkey data/ca.key -CAcreateserial \
  -out data/tls.crt -days 90 -extfile data/tls.ext

chmod 644 data/tls.key
```

The `chmod` step appears only in the macOS/Linux instructions.